A bakery chain signed up for the Anthropic managed version of Claude on Google Cloud to generate seasonal menu copy. Its Java developer copied environment settings from a sibling project that uses the Google managed version, then realized that the new workspace identifier had nowhere to go.

The two offerings have separate backends in the Anthropic Java SDK. Claude Models on Google Cloud (Anthropic managed) is served by `GoogleCloudBackend`, which is in beta and comes from `com.anthropic:anthropic-java-google-cloud`, installed alongside `anthropic-java`. Its `fromEnv()` method reads `ANTHROPIC_GOOGLE_CLOUD_WORKSPACE_ID`, `ANTHROPIC_GOOGLE_CLOUD_PROJECT` and Google Application Default Credentials.

```java
AnthropicClient client = AnthropicOkHttpClient.builder()
    .backend(GoogleCloudBackend.fromEnv())
    .build();
```

`GoogleCloudBackend.builder()` creates it as well. The copied settings, `CLOUD_ML_REGION` and `ANTHROPIC_VERTEX_PROJECT_ID`, belong to `VertexBackend`, which serves only the Google managed offering.